**Checking whose tokens a federation rule accepts and what it grants**

The OAuth scopes that an Anthropic federation rule grants on a minted token are recorded as one space-separated string, `oauth_scope`. The issuer whose tokens the rule accepts shows up twice: as a tagged ID in `issuer_id` and as a display name, current at read time, in `issuer_name`. An admin picks the slug identifier stored in `name`, and optional free text goes in `description`. Terraform configurations read all five from the `anthropic_federation_rule` data source.

```hcl
data.anthropic_federation_rule.example.oauth_scope
```